**Authorization code lifetime: 5 minutes in linked billing**

The authorization code that your app exchanges in linked billing (Claude Platform OAuth, beta) lasts 5 minutes and survives an `unauthorized_client` refusal. Repair the app's setup in the Claude Console and submit the same code again. A second refusal may only mean that the saved change hasn't reached `auth.claude.com`, which can take a few minutes, so wait and retry. An expired code requires the customer to approve again. If the cause is neither app setup nor a service account that no longer exists, contact Anthropic support or your account team.